Procurement at a national supermarket group likes to see a vendor's product tested before a contract is discussed. The group's platform architect wants to try Claude on supplier catalog cleanup, so she looks for a trial signup form for the Claude API and finds none.

The form is missing because the Claude API has no self-serve trial, meaning no trial that a customer can switch on alone. It has no free tier either, and new accounts carry no free credits. For an organization evaluating the API for enterprise use, the route is to contact Anthropic sales at claude.com/contact-sales and ask about a trial.

If she would rather begin without that conversation, she can buy credits on the Billing page of the Claude Console (`platform.claude.com/spending/billing`), where purchases start at $5 USD.